**What does a Claude plugin actually contain, and do I have to install it separately in each app?**

*I added one in the Claude desktop app yesterday. Now I want it in Cowork and Claude Code too. Is that two more installs?*

No further installs are needed. A Claude plugin is a package that bundles skills, MCP connectors, and commands and agents, so that all of those pieces get added to Claude as a single unit. When you add a plugin in claude.ai or the Claude desktop app, it's saved to your account. Because of that, the plugin you added yesterday is also available in Cowork and in Claude Code under that account, and you don't have to install it a second or third time.